**Keeping process lessons for future agents**

A team of people and AI agents improves its process by stopping regularly to say what is going well and what should change. Both sides contribute, humans and agents alike, and the agents are asked to store the observations for later use by other agents. Claude Academy's course "Building effective human-agent teams" schedules this review for each week's end and calls it a weekly retro.